Holding a parent-organization key does not merge the child organizations into one verification job. Anthropic keeps one Access Transparency transparency log (beta) for each organization, and the verifier is run once per child to match. What differs between the copies is the organization UUID and the file that stores the verified checkpoint between runs. In `axt-verify` terms, each child needs a distinct `--org` value paired with a distinct `--state` file.